`client.beta.organization.invites.create()` is the Anthropic Python SDK method (`anthropic>=1.1.0`) for inviting someone to a Claude Console organization through the Admin API. It sends a real email containing a sign-up link and records the role that the person gets on accepting. The returned invite has `id`, `email`, `role`, `status` (such as `pending`) and `expires_at`.

```python
INVITE_EMAIL = os.getenv("INVITE_EMAIL")
invite = client.beta.organization.invites.create(email=INVITE_EMAIL, role="user")
print(f"{invite.id} {invite.email} role={invite.role} status={invite.status}")
print(f"expires {invite.expires_at:%Y-%m-%d}")
```

Some organizations accept invites only to their own email domain, and there any other domain returns a 400.